Two sensible people sitting in one meeting could assign slightly different importance to the same criteria, say 30% and 25% from one and 28 and 27 from the other. Because of that, the weighted total that ranks options in a trade study is less objective than it appears: the calculation runs on typed-in figures, and the weights among them are opinions presented as facts. This reasoning belongs to the trade-study-report skill of the Claude for Manufacturing plugin.